# Troubleshooting Claude Code: `Login expired` or `Login reached its time limit`

**Symptom.** Model requests in Claude Code fail with `Login expired` or `Login reached its time limit`.

**Cause.** Your stored claude.ai login has expired, could not be refreshed, and no other saved credential took over. Team and Enterprise plan users can hit these errors even when a second credential is saved.

**Confirm it.** Run `/status`. An expired login appears as a `Login` row reading `Expired — log in again`. The row is there before any request fails, so it also works as an advance check.

**Related symptom.** Requests still succeed after expiry, but a different organization is charged. Claude Code can fall back to another credential you saved, such as a profile from `ant auth login`, and billing follows that credential's organization.

**Fix 1: sign in again.** Run `/login`.

**Fix 2: switch to Claude Console billing.** Two cautions apply. On a Team or Enterprise plan, check with your administrator beforehand, since the organization may limit which credentials you use. And if you continue an existing conversation, its earlier messages go to your Console organization.

Set one of these two variables in the terminal or CI job, then restart Claude Code in that same place:

```bash
# Option A: a key from the Claude Console
export ANTHROPIC_API_KEY="<your Console key>"

# Option B: a signed-in profile
export ANTHROPIC_PROFILE=default
```

**If option B seems to be ignored.** When `/login` previously saved an API key, Claude Code uses that key rather than the profile named in `ANTHROPIC_PROFILE`.